**Which tunnel component carried version `v0.4.9`**

Of the three components in release 3.0.0 of the Claude Enterprise MCP tunnel stack (December 15, 2026), only one had a version starting with zero. The Helm chart was at `3.0.0` and the proxy image at `v1.0.0`. Version `v0.4.9`, with the digest `sha256:c2c8d7e0b49f5cd892d76e9912d87a7c543d929425637d7d2fa7a57d1444f94b`, belonged to the tunnel client image, which is named `tunnel-client`.